**Why a repository review misses some MCP servers**

A Claude Code session may load Model Context Protocol (MCP) servers that appear nowhere in the project's server definitions. Three sources account for this: servers set up at scopes other than the project, claude.ai connectors, and plugins. The first two are configured outside the repository, and plugins can contribute servers of their own. Only the project-scoped servers live in the file that a team can commit to source control, which is named `.mcp.json`.